The cloud platform you use decides where you start when you want Anthropic to encrypt data under a key you hold. Customers of Claude Platform on AWS follow a separate procedure, Set up CMEK on Claude Platform on AWS, where CMEK means customer-managed key. Others open the Claude Console from the Google Cloud console, work through the own-key steps for adding cloud resources, and can do so without any bucket. That second route belongs to Claude Models on Google Cloud (Anthropic managed).